Deleting a transcript is your action to take in Claude Managed Agents (beta), since sessions hold state and their transcripts persist until you remove them. In data retention terms, Managed Agents is listed as not eligible for ZDR, which stands for Zero Data Retention. Self-hosted Managed Agents running under Legacy ZDR is the single exception to that ineligibility.